**Worked example: Launch Radar for a team on Linear**

Suppose a company tracks its launches only in Linear and wants to run Launch Radar, the Claude Managed Agent template from anthropics/claude-for-legal that writes a weekly memo on launches likely to need legal review.

*Calibration.* The product counsel has never run `/product-legal:cold-start-interview`, so `../../product-legal/CLAUDE.md`, the file that the `risk-classifier` worker reads, is not populated. A scan in this state would rely on keyword triggers only, which the README calls noisy. The counsel can run the interview or write the file by hand, with "Usually blocks / Usually requires work / Usually FYI" tables, and does so before the first scan.

*Deployment.* The template recognizes `LINEAR_MCP_URL`, `ATLASSIAN_MCP_URL`, `ASANA_MCP_URL` and `GDRIVE_MCP_URL`. The team leaves the Atlassian and Asana URLs unset, because the orchestrator and the `tracker-reader` worker skip MCPs that aren't configured.

```bash
export ANTHROPIC_API_KEY=sk-ant-...
export LINEAR_MCP_URL=... GDRIVE_MCP_URL=...
../../scripts/deploy-managed-agent.sh launch-radar
```

*Delivery.* By default the memo lands in `./out/`. The team wants it in Slack too and has two options. It could add a Slack MCP and update the `memo-writer` worker to post after writing. It chooses the other: its orchestration layer picks up `./out/launch-radar-<date>.md` and forwards it, so delivery stays out of the agent and testing is easier.

*Upkeep.* Later the company adds a product line. Until the calibration includes it, the radar cannot route on it, because the triage is only as current as the calibration. New regulators, new geographies and new third-party dependencies need the same update.